**Claude returned an empty string through the Messages API, yet `usage.output_tokens` isn't zero. Is that a billing bug?**

It's expected. Anthropic's API bills and rate-limits by token counts, because tokens represent the underlying cost to its systems, and the response's `usage` object reports those counts. They won't match the visible content of a request or response one-to-one.

Two steps cause the gap. The API transforms your request into a format suitable for the model, and the model's output then passes through a parsing stage before it becomes the API response. A non-zero `output_tokens` for an empty string response is one result. If you track spend or rate-limit use, read the numbers in `usage` instead of deriving them from the text you can see.